**Diagnosing an MCP tunnel connector in Claude Enterprise that fails to add or shows no tools**

A connector that uses an MCP tunnel sends its requests through the tunnel stack to your MCP server. When adding the connector fails, or it is added with an empty tool list, the request has stopped somewhere along that path. An Owner or Primary Owner can open the tunnel's page in claude.ai from **Organization settings > Tunnels** (https://claude.ai/admin-settings/tunnels). Work through these five checks in order.

1. **Confirm that the tunnel stack is connected.** Check the tunnel client's connection directly. A **Ready** status on the tunnel's page does not show whether the client is connected.
2. **Confirm the organization.** The organization that holds the connector must list the tunnel under **Tunnels**.
3. **Confirm the certificate.** As long as the page reads **Needs certificate**, Claude sends no requests to the tunnel.
4. **Compare the subdomain with the routes.** The subdomain in the connector URL has to match a route in each install. Docker Compose adds a requirement: the name must also appear under `servers` in `config/tunnel-client.yaml`. When the names differ, either fix the URL or add the route. A request for an unknown name never gets as far as the proxy.
5. **Check the path.** The connector URL must include the path of your MCP server, such as `/mcp`.

These checks have a version condition for research preview tunnels in claude.ai. Such a tunnel shows a **Beta** badge or **Beta token** on its page, or has no **Connect tokens** section, and the steps hold for it only on release 3.0.0 or later. With an older release, upgrade from the research preview or contact your Anthropic account team.